The eval-audit-and-sweep skill, part of Anthropic's "Picking the Right Model" workshop materials, has an audit check called "Token accounting from the API, not estimated." It asks Claude to confirm that an LLM eval records input tokens and output tokens for every trial, along with cache-read and cache-write tokens where the API exposes them. The counts should come from the usage block of the API response. The checklist's stated reason is that estimating tokens from string length is routinely off by enough to reverse a cost comparison.